The GitLab plugin in the Claude plugin marketplace is an integration with the GitLab DevOps platform. It connects Claude Code directly to a user's GitLab instance. Through that connection, repositories, merge requests, CI/CD pipelines, issues and wikis can all be managed from within the Claude Code workflow. The marketplace listing describes the plugin as offering "full access to GitLab's comprehensive DevOps lifecycle tools."